# Win32, WinForms and WPF Compared for the Zoom Video SDK on Windows

Zoom's partner-built Claude plugin, kept in the anthropics/knowledge-work-plugins repository on GitHub, has a video-sdk skill that includes the "UI Integration Guide for Zoom Video SDK Windows". The guide describes three ways to put a desktop interface on the SDK. Win32 is native C++ and uses the SDK directly, with no wrapper. WinForms is C# .NET and needs a C++/CLI wrapper, a layer that sits between the C# code and the native SDK. WPF is also C# .NET and needs the same kind of wrapper, plus conversion of video to `BitmapSource`.

| Aspect | Win32 | WinForms | WPF |
|---|---|---|---|
| Language | C++ | C# | C# |
| Wrapper | No | Yes (C++/CLI) | Yes (C++/CLI) |
| Video rendering | Canvas API | Raw Data Pipe | Raw Data Pipe + BitmapSource |
| Performance | Best | Good | Good (extra conversion) |
| Complexity | Medium | Medium | Higher |
| UI threading | Win32 message loop | `InvokeRequired` | `Dispatcher` |

The rendering row separates the frameworks by who draws the video. With the Canvas API, which Win32 apps use, the SDK does the rendering. With the Raw Data Pipe, which WinForms apps use, the application renders the video itself. WPF apps also take the Raw Data Pipe route and add `BitmapSource` on top of it.

The performance and complexity ratings are the guide's own. It places Win32 first on performance, rates both C# options Good, and attaches a note about extra conversion to WPF. WPF is the only framework whose complexity it rates above Medium.

Each framework also handles UI threading with its own mechanism. A Win32 app relies on the Win32 message loop, a WinForms app uses `InvokeRequired`, and a WPF app uses `Dispatcher`.